Ravi maintains a group of build servers that his developers reach over SSH from the Code tab of Claude Desktop. He installs Claude Code on those servers himself from an internal mirror. On the morning after laptops updated, a developer reported that her remote session would not start.

The release to check is Claude Desktop v18.57950.2 (2026-12-09). It bundled Claude Code 2.1.341 and changed what SSH hosts need to that same version. Administrators who install Claude Code on SSH hosts themselves, or serve it from their own mirror, had to add 2.1.341 before computers updated, or sessions on those hosts might not start. The SSH helper was unchanged in that release, still version b64ef881a84fdc08c3d2de36e2d39269e388a0bd, so for v18.57950.2 Ravi needed to add only Claude Code 2.1.341 to his mirror and hosts.